**Where Claude's citations feature is most valuable**

Citations, the Claude feature that links information in a response to its location in a supplied document such as a PDF, is particularly valuable in professional, academic or research contexts. Those are settings where accuracy and source attribution are critical. The reason is that citations stop Claude from being treated as a black box and turn it into a transparent research assistant that shows its work. The feature can be used with Claude on Amazon Bedrock.